Seventy times more loan application processing capacity, with no added headcount, is what a representative of one leading fintech company reported in an Anthropic case study. The 70x number describes one client example rather than a result across all customers. The representative called the change "transformative for our business growth and customer satisfaction" and attributed it to the Claude-powered AI Risk Agents built by Inscribe.